**Q: I've been extending one of the anthropics/financial-services templates. My reading is that a worker can't have helpers of its own under callable_agents. Have I got that right?**

You have. The managed-agent README in anthropics/financial-services describes `callable_agents`, the field for multi-agent delegation in Claude Managed Agents, as a research preview that supports one delegation level. In its words, "An orchestrator can call workers; workers cannot call further subagents." The orchestrator is the top-level agent, and the workers are the subagents it delegates to. In the `gl-reconciler` template, for example, the orchestrator can call reader, critic and resolver, but none of those three can call a subagent in turn.